Wei writes firmware and wants Claude's replies to stay in view while he jumps between header files. His officemate Sofia, a technical writer, would like each new conversation to sit next to her documents like any other file. Both use Claude Code in VS Code, and neither is happy with where the chat shows up.

The Claude Code VS Code extension has a Command Palette command for each preference:

- **Claude Code: Open in Side Bar** keeps the chat panel visible while you work, which suits Wei.
- **Claude Code: Open in New Tab** opens a new conversation as a tab beside your files, which suits Sofia.

Running either command also sets the default, so Claude Code opens in that place from then on. If Wei later wants tabs, he runs the other command.